Liam is writing the startup code for a Windows kiosk that connects hotel guests to a remote concierge by video. He has a class ready to handle events, settings to apply and a call to enter, and he is unsure which comes first.

The Zoom plugin, partner-built and kept in anthropics/knowledge-work-plugins, settles the order in its Windows Video SDK guide "SDK Architecture Pattern". The delegate, the app's `IZoomVideoSDKDelegate` subclass that receives event callbacks, is registered before joining a session. The guide's sequence is `addListener`, then `initialize`, then `joinSession`:

```cpp
// Register delegate BEFORE joining
sdk->addListener(new MyDelegate());
sdk->initialize(initParams);
sdk->joinSession(context);
```

`sdk` is the root object from `CreateZoomVideoSDKObj()`, `initParams` is a `ZoomVideoSDKInitParams`, and `context` is a `ZoomVideoSDKSessionContext`. The guide starts audio and video in `onSessionJoin`, one of that delegate's callbacks.